**Q: I ran the exact same eval on my Claude API agent twice and got different scores and different bills. Did I break something?**

Probably not. Model outputs on the Claude API are nondeterministic, so an identical agent configuration can land at a different pass rate and a different cost per task from one run to the next. The Claude Cookbook's cost optimization guide (August 9, 2026) gives the same warning about its own notebook: live runs may not match the printed results. For a cost audit, this means that one run can't tell you whether a change helped or hurt. Run many parallel trials of each configuration and make decisions from a representative distribution of pass rates and costs, not a single sample.